**Changing the scan model in a Claude Security workflow**

Setting `ANTHROPIC_MODEL` under `env:` will not change which model performs a Claude Security scan in GitHub Actions, since the action ignores that variable there. The choice belongs in the `model` input. Pick a model with auto mode support, and let only text chosen by people with write access form the value. Either an alias or a full name works, but a cloud provider requires the full name unless `default_sonnet_model` or `default_opus_model` supplies the name behind the alias `sonnet` or `opus`.

```yaml
        with:
          use_foundry: "true"
          foundry_resource: your-resource-name
          model: sonnet
          default_sonnet_model: claude-sonnet-5
          default_opus_model: claude-opus-4-8
```